**Design note: passing alerts from an internal tool to a Claude Code routine**

*Goal.* Our internal tool will start a Claude Code session when an alert arrives. It will call `POST https://api.anthropic.com/v1/claude_code/routines/{routine_id}/fire`, which launches a new run of an existing routine. A routine is a prompt, repositories, and connectors saved in Claude Code on the web.

*Client.* We send the HTTP request ourselves, because this endpoint has no SDK support. The Claude Platform APIs under `/v1/...` are available in all client SDKs, but this path sits under `/v1/claude_code/...` on the Claude Code product surface. Runs count as Claude Code subscription usage on claude.ai, not Claude Platform usage.

*Payload.* The alert body goes in the optional `text` string, which the routine receives as initial context alongside its saved prompt. We keep it within the maximum of 65,536 characters. We add no custom top-level fields, as the endpoint ignores fields that it does not know. Manual runs with no context send no body at all.

```json
{"text": "Sentry alert SEN-4521 fired in prod. Stack trace attached."}
```

*Structured alerts.* Some alerts arrive as JSON. Nothing in `text` is parsed, so if we forward that JSON the routine gets it as a literal string.

*Result handling.* The call comes back once the session exists, with the session ID and URL. It does not wait for completion or stream output, so our tool records "started" and displays the URL.

*Risk.* Claude Platform APIs are stable or standard beta, while this endpoint is experimental. Request shapes, response shapes, rate limits, and token semantics might change, so the call lives in one small module.